**Working around a retired agent model for one session**

When an agent's model has been retired and the agent hasn't been updated yet, session creation in Claude Managed Agents (beta) normally fails with a 400 error. One session can still go ahead if the creation request supplies a supported model, which takes the retired model's place for that session. Supplying another retired model gets a 400 error too, as does any request that assigns a retired model to an agent. The mechanism that swaps the model per session is the session override.